**Q: Is the pagesjaunes plugin for Claude only for finding tradespeople?**

No, its range is wider than that. According to its listing in the Claude marketplace, pagesjaunes covers tradespeople and also restaurants, hotels, shops and services near you. The listing describes a simple way of using it: you describe what you need, and you get back a selection of the most relevant French businesses to help with it. A request for somewhere to eat or a place to stay fits its stated scope just as a request for a tradesperson does, as long as the business you are after is a French one.